**The `cloudflared` service in an MCP tunnel deployment**

`cloudflared` is the service that runs the tunnel in the Docker Compose deployment of MCP tunnels for Claude Platform (research preview). It takes the tunnel token from the `TUNNEL_TOKEN` environment variable and targets `http://localhost:8080`. Its `network_mode` places it in the network namespace of the `mcp-proxy` service, which is how that localhost address reaches the proxy.

```yaml
    command: tunnel --no-autoupdate run --url http://localhost:8080
    environment:
      - TUNNEL_TOKEN
    network_mode: "service:mcp-proxy"
```